**Built-in tools card: what it covers for web tools**

The Built-in tools card on the Claude Console's agent form has a `web_search` row and a `web_fetch` row, and those rows are where allowed or blocked domains are set for a Claude Managed Agents agent (beta header `managed-agents-2026-04-01`). Two other web settings are entered elsewhere. `max_content_tokens`, the cap on fetched content, and `user_location`, which localizes search results, go in the Raw view of the agent's configuration.